**Does label blocking get assigned person by person, or does it hit everybody?**

It covers the tenant's users as a whole. Sensitivity label blocking in Claude's Microsoft 365 connector is set up by a Claude Owner or Primary Owner, who connects the organization's Microsoft Entra tenant (the organization in Microsoft Entra) and picks Microsoft Purview sensitivity labels under **Organization settings > Data and privacy**. From then on, the block applies to everyone who connects to Microsoft 365 with a work or school account from that tenant. The feature is available on Enterprise plans, with some exceptions, and Claude can still read a labeled file when Microsoft reports no label for it.